The `compliance_api_accessed` activity from the Compliance API Security posture endpoint (`GET /v1/compliance/organizations/{organization_id}/security_posture`) is recorded once a request passes the key, scope, and version checks without a query parameter. What happens afterward does not matter: the activity is recorded whether the request succeeds or fails. This applies to a key for the parent organization and to a key for a single organization on Claude Enterprise.